**Q: I'm confused. An MCP spec revision marked "Final" seems to be the old one, but a "Final" SEP sounds like an approved one. Which is it?**

Both readings are right, because the Model Context Protocol uses the word in two senses, as SEP-2596 (created 2026-04-17) points out.

A specification revision is Final when a later revision has superseded it. That meaning comes from the MCP versioning guide, where revisions are Draft, Current or Final. A SEP reaches Final when its status advances under the SEP guidelines. SEP-2596 itself is Final in this second sense and is kept as a record of the design as accepted.

Context usually settles which is meant. Where it doesn't, SEP-2596 spells out "the SEP reaches Final" or "Final revision".